# Annotated walkthrough: a `PreToolUse` validation script in Claude Code

The `db-reader` subagent sets `tools: Bash` in its frontmatter and attaches this hook, so Claude Code runs the script ahead of every Bash tool call:

```yaml
hooks:
  PreToolUse:
    - matcher: "Bash"
      hooks:
        - type: command
          command: "./scripts/validate-readonly-query.sh"
```

The Bash script has four parts.

**Read the input.** Hook commands receive their input as JSON via stdin.

```bash
INPUT=$(cat)
```

**Extract the command.** If `jq` can't read the input, the script exits 2, the code that blocks a tool call. A missing command becomes an empty string, so that case isn't blocked.

```bash
COMMAND=$(echo "$INPUT" | jq -er '.tool_input.command // ""') || { echo "Blocked: can't read hook input" >&2; exit 2; }
```

**Match write keywords.** The `-i` flag makes the search case-insensitive. On a match, the script writes its message to stderr and blocks.

```bash
if echo "$COMMAND" | grep -iE '\b(INSERT|UPDATE|DELETE|DROP|CREATE|ALTER|TRUNCATE)\b' > /dev/null; then
  echo "Blocked: Only SELECT queries are allowed" >&2
  exit 2
fi
```

**Finish without blocking.**

```bash
exit 0
```

The message says that only `SELECT` queries are allowed, but the pattern is narrower than that. It rejects commands containing seven common SQL write keywords, and other writes pass, so `db-reader` should connect with a read-only database user.

Setup differs by platform. On macOS and Linux, run `chmod +x ./scripts/validate-readonly-query.sh`, or the hook fails instead of blocking. On Windows, write the hook script in PowerShell and add `shell: powershell` to the hook entry.